Deciding which data an agent can reach comes down to deciding which connectors, or MCPs, an admin turns on, says Jason Clinton in his CISO's guide to agentic AI. Two steps stand before a connector works: organization-wide enablement by an admin, followed by each user's authorization of their own account. Access can be handled by role as well, with IdP (identity provider) groups assignable to roles and an enabled connector becoming available to all members of the role. Claude Cowork implements this, and Clinton calls it a two-gate model.